"Allow members to export their own data" is a Claude organization setting that lets users export their own chats without an export of the whole organization. Both Owners and Primary Owners can turn it on. It is located in Organization settings > Data and privacy, in the "Data management" section.